**Q: My agent went wrong three turns ago. I assumed `fork()` on the Claude SDK message thread helper could branch from an older response. How do I point it there?**

You can't, because a fork always starts from the whole conversation and never from an earlier response. This applies to the helper for message threads, the Claude API beta (`message-threads-2026-08-12`) that keeps a conversation on the server.

To rewind, use the params, which hold the helper's fields and full conversation: `thread.params` (C# and Go `thread.Params`, Java `thread.params()`, PHP `$thread->params()`). Cut `messages` back to drop the later turns, then pass the params to the method that creates a helper. The new thread begins from the shortened history. In every SDK except Ruby, pass the request options again, since the params omit them.